**`gatewayInternalNetworks` with NAT, containers, WSL2, VPNs and proxies**

`gatewayInternalNetworks`, the Claude Code managed setting (v2.1.268 or later) for a Claude apps gateway on owned public IPv4 space, requires a direct connection from inside the gateway's declared block. `/login` refuses a machine behind NAT, inside a container or WSL2, or on a VPN whose address pool sits outside the block, and it names the address the machine connected from. If `HTTPS_PROXY` applies to the gateway host, `/login` also refuses and names the `NO_PROXY` entry to add.